Amazon Bedrock identifies Claude Opus 5.5 with prefixed model IDs, and there are two of them:

```text
Amazon Bedrock                     anthropic.claude-opus-5-5
Amazon Bedrock (bedrock-runtime)   global.anthropic.claude-opus-5-5
```

The first adds `anthropic.` in front of the plain name. The second, for bedrock-runtime, adds `global.anthropic.` instead. The unprefixed `claude-opus-5-5` is the ID used on the Claude API and several other platforms, and it is not the ID for either Bedrock option.